A Python developer at a parcel-locker company is helping colleagues port his Claude prototype to their own languages. They search their SDKs for the class he used, `AnthropicVertex`, and several can't find it.

The Anthropic client SDK supports Claude Models on Google Cloud (Google managed), the offering Google operates in Agent Platform, through `AnthropicVertex`. Six languages give it their own name:

| Language | Name |
| :--- | :--- |
| C# | `AnthropicVertexClient` |
| Go | `vertex.WithGoogleAuth()` |
| Java | `VertexBackend` |
| PHP | `Anthropic\Vertex\Client` |
| Ruby | `Anthropic::VertexClient` |
| Rust | `vertex::Client` |

So the colleague on the Ruby admin panel looks for `Anthropic::VertexClient`, the one on the Java backend looks for `VertexBackend`, and the Go developer uses `vertex.WithGoogleAuth()`. Each one first installs the package that provides it in that language.